An organization's Slack defaults may turn Claude off while a Claude Tag API read with inherited values reports it on for a channel. One cause is Enterprise Grid sharing: the same channel is set up under another Grid workspace, which stores `true` for it, and both the channel and its own workspace leave the value unset. Only `enabled` (`Enabled` in C# and Go) crosses workspaces like this. The reported `true` isn't proof of behavior, since in a channel shared across workspaces Claude might use the Slack defaults alone, invisibly to the API. The API is in beta for Claude Enterprise organizations only.